**Amazon Bedrock: what a schema mismatch returns**

Amazon Bedrock reports a failure to enforce a structured outputs schema as an error. A request gets a 400, and for JSON outputs its message says "the response could not be completed to match the schema." A stream instead ends with an error, which might not give the reason. This differs from the standard Claude API result on models later than Claude 5.5, where the response has status 200 and `stop_reason: "schema_enforcement_failed"`.